The platform team at an online retailer sends its AWS traffic through an in-house gateway. Nadia, one of its engineers, wants Claude Desktop's model requests to take that route too, and she is considering DNS overrides to force it.

A configuration key handles this. In Claude Desktop on 3P (third-party inference), `inferenceBedrockBaseUrl` is a string, available since version 1.2581.0, meant for VPC endpoints or gateway proxies. It appears as **Bedrock base URL** in the in-app configuration window. Nadia enters `https://` and the host, plus any path that the host needs. Amazon's hosts for Bedrock Mantle, the Anthropic-native API surface of Amazon Bedrock, need the `/anthropic` path, as in `https://bedrock-mantle.us-east-1.api.aws/anthropic`. A value set in an MDM profile needs no user approval, while one delivered by a bootstrap server falls under consent and origin rules.